An IT administrator heard an odd complaint from an engineer: clicking an old entry in Claude Code's list of background jobs had started a month-old refactoring task all over again, unasked.

The Claude Code version explains it. The entry was a background session that had ended while the background service was off, and transcript cleanup had since removed its saved conversation. Before v2.1.248, opening such a row re-ran the session's original prompt, which could pull a weeks-old task back into the foreground.

The administrator's fix is to move the engineer to v2.1.248 or later. There, Claude Code refuses with `This session's saved conversation is no longer on disk` and leaves the choice to the user: `claude rm <id>` deletes the row, and `claude respawn <id>` deliberately runs the original prompt as a fresh conversation.